Businesses that already have a checkout keep using it when they add a shopping assistant built on Claude. The assistant fills the cart and stages a summary, and the customer confirms that summary in the app. If the checkout is hosted, its URL bypasses the model entirely, going from the developer's back end to the host that renders it. The shopping agent in Claude for commerce, an open-source blueprint to fork and adapt, handles checkout this way.